A supervising attorney has collected her clinic's handbook, filing guides and old memos over many semesters, and she is frustrated that new students go straight to a database without opening any of them.

The `research-start` skill in Anthropic's legal-clinic plugin (anthropics/claude-for-legal) puts those materials first. Its Step 0 tells Claude to read the clinic's own seed documents before building the research roadmap. Seed documents are the files the supervising attorney uploaded at cold-start, the plugin's initial setup: handbook, filing guides, local court rules, intake forms, example case files and prior memos.

The skill's reasoning is that these files are pre-vetted and jurisdiction-specific, and it claims they "will beat any Westlaw query on the first 20 minutes of a student's research." The rest of the roadmap is still built after that step.